`commonroom_create_segment` is what the Common Room prospect skill has Claude offer when a seller's criteria map to Common Room filters. A segment built from those filters stays current as companies start or stop matching. When the criteria don't map to filters, the skill tells Claude to create a segment with no filter and add the saved records to it with `commonroom_update_object`, up to 100 per call.